A Ruby developer at a bookkeeping startup is wiring up an agent that Anthropic will host, and she needs the address to call, the version header to send, and a list of available tools.

For Claude Managed Agents, the API base is `https://api.anthropic.com/v1`, and calls include this header:

```
-H "anthropic-version: 2023-06-01"
```

Many examples also append `?beta=true` to the URL. There are two main ways in besides the Console. One is curl or an SDK, and SDKs exist for Python, TypeScript, Java, Go, C#, Ruby and PHP, so her language is covered. The other is the `ant` command-line tool, which she can install with Homebrew:

```bash
brew install anthropics/tap/ant
```

A release binary or `go install` also works for getting `ant`. She can use the Ruby SDK in her product and `ant` from the terminal.